Marcus, a research engineer, has spent an afternoon typing nested braces to describe one function's arguments so that Claude can call it. The description is now longer than the function.

With the MCP Python SDK, the `@mcp.tool` decorator does this work. It combines the function's type hints with descriptions given through pydantic's `Field` and automatically creates the tool schema, the JSON description of the tool that Claude can understand and use. This example is written for version 1 of the SDK, where `mcp` is a `FastMCP` server object and `docs` is a dictionary of document contents:

```python
@mcp.tool(
    name="read_doc_contents",
    description="Read the contents of a document and return it as a string."
)
def read_document(
    doc_id: str = Field(description="Id of the document to read")
):
    return docs[doc_id]
```

The `str` hint gives the parameter's type, and `Field` gives its description. A few decorated lines like these replace what took dozens of lines of hand-written schema.